An engineering manager at a manufacturer, Olga, keeps Jira on the company's own servers. She opens the list of services in Claude Tag, sees **Jira & Confluence**, and assumes it will accept her server's address.

That entry doesn't cover Atlassian Data Center, the self-hosted edition, because Data Center authenticates with a personal access token sent as a Bearer header. For Atlassian setups outside what the **Jira & Confluence** entry handles, Claude Tag offers the custom connector, a form where an admin chooses the credential type and the sites it may be used with.

Olga adds her instance as a custom connector, selects the **Bearer** credential type, and enters the instance's hostname under **Allowed websites**. One condition needs checking with her network team first: in an Anthropic-hosted environment, the instance must be reachable from the public internet.